Six fields are yours to edit when retrying a refused Claude request with its token: `service_tier`, `metadata`, `stream`, `stop_sequences`, `max_tokens` and `model`. The `fallbacks` field has to go. Ten others must equal the original once parsed, whatever the key order or whitespace: `messages`, `system`, `tools`, `tool_choice`, `mcp_servers`, `container`, `context_management`, `cache_control`, `output_config` and `thinking`, with narrow exceptions for `thinking`, `output_config.effort` and `output_config.task_budget`. These are the matching rules of fallback credit, a Claude Platform beta.